**A refused action that ran anyway**

An online shop's returns agent can call a Go function that issues refunds. A refund call was denied, yet the logs show the function executed. The service has not updated its dependencies for some time.

The SDK version is the thing to check. The shop uses the session tool runner for Claude Managed Agents (beta, `client.Beta.Sessions.Events.NewToolRunner` in the Go SDK), which is meant to run only allowed custom tool calls and send their results. An older runner can run a call that was denied, so use the latest Go SDK with it. The module installs with:

```bash
go get github.com/anthropics/anthropic-sdk-go/v2
```

The runner never sends confirmations itself. The shop's own event loop, running beside it, still answers calls paused with an `ask` permission by sending allow or deny.